**From HTTP status to error code in Claude API Organization endpoints**

Five HTTP statuses are paired with named errors in the Claude API's Organization reference, and each error's details object contains an `error_code` field. Status 400 goes with `org_member_limit_exceeded`, detailed by `OrgMemberLimitExceededErrorDetails`. Status 403 goes with `api_key_requester_unconfirmed` and `APIKeyRequesterUnconfirmedErrorDetails`. For 404 the code is `rbac_role_not_found`, with `RBACRoleNotFoundErrorDetails`. A 409 corresponds to `concurrent_membership_change` and `ConcurrentMembershipChangeErrorDetails`, while 503 is used for `change_outcome_unknown`, whose details object is `ChangeOutcomeUnknownErrorDetails`.